Before retiring some old credentials, Nadia, a DevOps engineer, wants to know how much spend still flows through each one, no matter which person or service account was behind the calls. The Claude API's Get Cost By Dimension endpoint (beta) has a dimension for that:

```http
GET /v1/organizations/analytics/cost?starting_at=2026-09-01T00:00:00Z&group_by[]=api_key_id
anthropic-beta: analytics-usage-cost-2026-08-24
```

Each row's `group.api_key_id` is the tagged ID (`apikey_...`) of the API key that authenticated the requests, whichever identity `actor` resolves to. That differs from `actor`, which names a key only when no user, service account or federated identity is attributed. Usage that no API key authenticated has a null `api_key_id`, so Nadia should expect a null row and not read it as an error. The field is populated only when `api_key_id` is in `group_by[]`. She calls the endpoint with an Admin API key or a key holding the `read:analytics` scope.